`access_type` is one of three things that a platform on the Claude API verifies on its own side when an end customer's zero data retention (ZDR) status isn't `active`. This check follows the questions to the end customer, the platform's customer who applied to Anthropic. The user profile's `access_type` must be `application`, the Platform Zero Data Retention terms must be accepted, and every prerequisite must be met, such as the Legacy ZDR arrangement. If the end customer is approved and the status still isn't `active`, the platform asks its account team to have Anthropic check the user profile.